**Agent file structure in the agent-development skill**

The agent-development skill, part of Anthropic's plugin-dev toolkit, teaches how an agent file for a Claude Code plugin is built. The file consists of YAML frontmatter plus a system prompt. The frontmatter fields are `name`, `description`, `model`, `color` and `tools`. The skill also teaches a format for the description that uses `<example>` blocks, whose purpose is reliable triggering of the agent.